**Moving from Subskill 1 to Subskill 2 in a prior authorization review**

The user decides whether a review continues past intake in the anthropics/healthcare Prior Authorization Review skill. Claude is instructed to pose a Y/N question: a Y hands control back to the orchestrator, which executes Subskill 2, and an N leads to saving state and exiting. Before asking, Claude recaps the request ID, member, service, matched policy, count of criteria met, overall confidence, recommendation and created files. This recap and handoff make up Step 9 of the Intake & Assessment subskill.